**Q: As I understand it, the Plugins page for Claude Enterprise is desktop-only and has to be enabled before anyone sees it. Correct?**

No, on both points. When Anthropic announced the Plugins page for Claude Enterprise plans on December 7, 2026, it said the page was rolling out in the web app as well as the desktop app. The page is also on by default, so it does not wait for someone to enable it. The Plugins page is where Enterprise members find skills and connectors as plugins. It was described as still rolling out on the announcement date.